An administrator reviewing an MCP tunnel deployment in Claude Enterprise may find a certificate authority (CA) from setup that nothing uses. That CA does not have to stay valid, because it can be revoked. The condition is part of the action: it targets a CA that is unused. Anthropic treats this revocation as a repair to the tunnel's setup and places it under the heading "Setup repairs," next to rerunning setup.